**Incident review: a ticket classifier that still called Claude Sonnet 3.5**

This example review follows a support team whose ticket classifier ran on the Claude API in autumn 2025.

**What happened.** Every classification request began to fail. On October 28, 2025, Anthropic retired the Claude Sonnet 3.5 models, and from then on all requests to them returned an error. Retrying could not help, so the fix was a different model.

**Option rejected.** An engineer suggested Claude Sonnet 3.7 as the nearest version. Its deprecation had been announced on the same day, October 28, so the team looked at newer models.

**Options considered.** Two recent launches were candidates:

- Claude Haiku 4.5 launched on October 15, 2025 as Anthropic's fastest and most intelligent Haiku model at that point, with near-frontier performance. It was described as ideal for real-time applications, high-volume processing and cost-sensitive deployments that require strong reasoning.
- Claude Sonnet 4.5 launched on September 29, 2025. Anthropic then called it its best model for complex agents and coding, with the highest intelligence across most tasks.

**Decision.** Classification was high in volume and sensitive to cost, so the team chose Claude Haiku 4.5.

**Follow-up.** The team wanted labels in a fixed JSON shape. Structured outputs, which guarantee schema conformance through JSON outputs or through strict tool use for validated tool inputs, launched in beta on November 14, 2025 behind the header `structured-outputs-2025-11-13`. That launch covered Claude Sonnet 4.5 and Claude Opus 4.1 and did not list Claude Haiku 4.5. Support for Claude Haiku 4.5 followed on December 4, 2025.